Translators at a localization agency settled many terminology choices in Claude Enterprise chats, and a developer now wants to harvest them into a glossary. Three of the conversations she was told to start with yield no text at all.

Each one hit a different limit of the Claude Compliance API, which cannot return removed content of these kinds:

- Content that the organization's retention policy removed.
- Content of chats that users deleted in claude.ai. Such chats still appear in the list, with `deleted_at` populated.
- Content hard-deleted through the Compliance API, which is permanent and has no recovery window.

Future glossary runs depend on copying content earlier. She can export chats and files before the retention window expires, archive chat content as she ingests it so that it outlasts user deletion, and retrieve the target content before any workflow issues a `DELETE`.